Knowing when a resumed session has degraded is an operating question for the Claude Cookbook scheduled repository reviewer (Claude Agent SDK, Python). Each follow-up run echoes the findings of the review before it, and a steady number of them, together with `same_session=True`, means continuity is working. A number that falls away means the session should be reset by deleting the session file beside the script. The value to watch is `recalled_findings` on the follow-up's `RESUME-LINK` line.